A wedding photographer has bookings arriving at a Gmail address, supplier mail in Outlook, and an older Yahoo mailbox that past clients still write to. She wants an AI assistant to see all three without a separate setup for each one.

Mailopoly, a plugin listed in the Claude marketplace on claude.com, is aimed at this problem. According to its listing, Mailopoly connects all of a user's accounts at once, naming Gmail, Outlook, Yahoo, iCloud and any IMAP mailbox. The listing says the user's AI assistant then gets every one of those accounts through a single connection. All three of the photographer's providers are named there, so by that description one Mailopoly connection would carry the three mailboxes. The listing page has an "Add to Claude" button, which opens in a new tab.